To keep its database tidy, a camping-gear shop's chatbot moves each web search result next to the search request that caused it. The question comes up when Claude calls web search, a server tool run by the Claude API, together with the shop's stock function. The search waits while the stock function runs, and because Claude called it directly, its result block comes first in the `content` of the next response. Leave it there. Later Messages API requests should keep three separate messages in order, as in this Python fragment:

```python
messages += [
    {"role": "assistant", "content": first_response.content},
    {"role": "user", "content": tool_results},
    {"role": "assistant", "content": next_response.content},
]
```

Here `tool_results` is the list of `tool_result` blocks for the stock function, and `next_response.content` begins with the `web_search_tool_result` block.